**External Storage `status.type`**

`status.type` reports the state of External Storage, a bucket in the organization's own cloud account registered through the Claude API (beta). It takes one of four values:

- `pending_configuration`: the storage isn't verified yet.
- `available`: the storage is verified, no Workspace has it attached, and Anthropic doesn't use the bucket.
- `active`: at least one Workspace has it attached.
- `draining`: no Workspace has it attached, and a Workspace can attach it again unless `removal_started` is true.